**Can `ant beta:sessions connect` run in a job with no TTY? I want a scripted message-and-reply check against a Claude Managed Agents session.**

No, `ant beta:sessions connect` needs an interactive terminal. It is the `ant` CLI command for chatting with a session. Where no interactive terminal is available, split the exchange across two commands:

- `ant beta:sessions:events send` sends your message to the session.
- `ant beta:sessions:events list` reads the session's events, which is where you find the reply.

If the session lives on a self-hosted Claude Managed Agents server and your job's shell doesn't keep variables between commands, set `ANTHROPIC_BASE_URL` and `ANTHROPIC_API_KEY` again in each `ant` command. Otherwise `ant` calls the hosted service rather than your server.